**Members with usage**, a tile on the **Breakdown** tab (beta) of **Analytics** in the Claude government organization admin portal, can show a different number from **Active users**. There are three reasons. **Active users** leaves out members who only opened Claude Desktop, since a user is active only if Claude answered them at least once. It covers different periods: daily, weekly, and monthly. It also shows one kind of seat tier at a time, either Anthropic-managed or self-managed.